**Q: Our agent runs long conversations with `tool_runner(compaction_control=...)`. That argument is gone in v1 of the Anthropic Python SDK. What replaces it?**

Server-side compaction replaces it. Compaction summarises the conversation, and the server-side version does so inside the API instead of with an extra client round-trip. Version 1 removed the `compaction_control=` argument and the `CompactionControl` dict. Configure the replacement through `context_management`, with the `compact-2026-01-12` beta enabled:

```python
runner = client.beta.messages.tool_runner(
    ...,
    betas=["compact-2026-01-12"],
    context_management={
        "edits": [
            {"type": "compact_20260112", "trigger": {"type": "input_tokens", "value": 100_000}}
        ]
    },
)
```

The trigger's `value` takes over from the old `context_token_threshold`, and it must be at least 50,000 tokens.